**Q: My agent has a custom tool that builds a Markdown report. What's the proper way to hand that file back to Claude? Pasting it into a plain text block feels sloppy.**

Return a `resource` block. In the Claude Agent SDK, a custom tool is a function you define for Claude to call, and its result has a `content` array that accepts this block type. A resource block embeds one piece of content, identifies it with a URI, and carries the content itself inline in its `text` or `blob` field. It suits tools that produce a generated file, like your report, or a record pulled from an external system.

```typescript
return {
  content: [
    {
      type: "resource",
      resource: {
        uri: "file:///tmp/report.md",
        mimeType: "text/markdown",
        text: "# Report\n..."
      }
    }
  ]
};
```

Your Markdown goes in `text`. The `blob` field is for base64-encoded binary content and works only in the TypeScript SDK.